# Change Request Declined: Removing Limited Networking

**Product:** Claude Managed Agents (beta), cloud environment

**Request:** "Our agent's `web_fetch` domain list is already short. Can we stop using a `limited` environment?"

**Decision:** Keep both controls.

**Reasoning.** Two controls address data leaving over an open network: limited networking and the `web_fetch` domain list. The domain list belongs to one tool. A `bash` command that posts a file to an outside host runs in the sandbox, where environment networking applies and the `web_fetch` list does not.

Dropping `limited` would also remove a limit from the web tools. Both `web_search` and `web_fetch` run on Anthropic's servers rather than in the sandbox. Each is bound by its own domain list and by the organization's web search and web fetch settings in the Claude Console, and in a `limited` cloud environment the environment's allowed hosts bind them too.

**Follow-up from the requester:** "The agent runs on `claude-sonnet-5-6`. Wouldn't it ignore a malicious page?"

A page can hide instructions that steer an agent, an attack called prompt injection. Claude has inherent resilience to it, but model behavior does not count as a security control. The settings are what limit the damage from an attempt that works.

**Two cautions that remain with both controls on.**

- The limits in Managed Agents do not replace one another. An environment with restricted hosts still lets the agent use a credential against any host you allowed.
- Whatever the agent may read, it can place in its reply or in tool output. Data that must never leave the sandbox should not be put there.